A seafood distributor keeps Claude's Slack add-ons in a database table and treats that table as the only truth. Add-ons that staff set up by hand vanish after each sync.

The sync uses Update Bundle Plugins in the Claude Tag API (beta, Claude Enterprise organizations only), which removes whatever the request omits from a Bundle, the instructions and access attached to Slack channels or workspaces. The list can move between syncs. People can edit it in claude.ai, and read-only mode doesn't stop them. For some services, connecting a credential also leads claude.ai to add Anthropic's plugin for that service.

Three steps make the sync safe:

1. Call Get Bundle Plugins for the current list.
2. Merge plugins that appeared since the previous request into the table's copy.
3. Send the merged list as `plugin_ids`.

Skipping the read is risky, since removed plugins can't always be restored.